For a remote choir's rehearsal app on Windows, Mei wants each singer's tile to refresh when that singer's camera or sound changes, when the featured video changes, or when different people become audible.

Four callbacks of `IZoomVideoSDKDelegate`, the C++ event interface of the Zoom Video SDK for Windows, report these changes. The Windows API reference in the Zoom plugin of Anthropic's knowledge-work-plugins repository gives them a matching shape: a helper object first, then a list of users. The video pair, `onUserVideoStatusChanged` and `onSpotlightVideoChanged`, passes an `IZoomVideoSDKVideoHelper*`. The audio pair, `onUserAudioStatusChanged` and `onUserActiveAudioChanged`, passes an `IZoomVideoSDKAudioHelper*`. Mei uses the list in each callback to decide which tiles to redraw.

```cpp
virtual void onUserVideoStatusChanged(IZoomVideoSDKVideoHelper* pVideoHelper,
                                     IVideoSDKVector<IZoomVideoSDKUser*>* userList) = 0;
virtual void onSpotlightVideoChanged(IZoomVideoSDKVideoHelper* pVideoHelper,
                                    IVideoSDKVector<IZoomVideoSDKUser*>* userList) = 0;
virtual void onUserAudioStatusChanged(IZoomVideoSDKAudioHelper* pAudioHelper,
                                     IVideoSDKVector<IZoomVideoSDKUser*>* userList) = 0;
virtual void onUserActiveAudioChanged(IZoomVideoSDKAudioHelper* pAudioHelper,
                                     IVideoSDKVector<IZoomVideoSDKUser*>* list) = 0;
```